**Q: I'm making a custom output style for Claude Code. What options can I put in the YAML at the top? I was hoping to set `model` like in my skills.**

`model` isn't one of them. An output style, which is a custom instruction set that adjusts how Claude works, is a file in `output-styles/*.md`, and its frontmatter accepts four fields:

- `name`
- `description`
- `keep-coding-instructions`
- `force-for-plugin`

Each Claude Code file type has its own field list, so a field that skills or subagents accept doesn't automatically carry over to output styles. Model defaults belong in `settings.json`.